A researcher using Claude Code with the sandbox on needs finer control over files: her analysis scripts should save results to a folder outside the project, and they should not overwrite a raw-data folder.

The Claude Code setting `sandbox.filesystem` controls which paths sandboxed commands can read and write, and it can go in any settings file: user, project, local, or managed. It is an object holding five path arrays, `allowWrite`, `denyWrite`, `denyRead`, `allowRead`, and `ask`, along with two Booleans, `allowManagedReadPathsOnly` and `disabled`. The `disabled` key turns filesystem isolation off. By default the whole object is unset, so the default read and write limits apply. She uses two of the arrays in the project's `.claude/settings.json`:

```json
{
  "sandbox": {
    "filesystem": {
      "allowWrite": ["~/results"],
      "denyWrite": ["./raw-data"]
    }
  }
}
```